Exactly 120 more tokens are added to a tool-enabled Claude API request on certain models when one setting changes. Claude Sonnet 5 goes from 354 to 474 tokens and Claude Opus 4.8 goes from 290 to 410. Claude Haiku 5.5 and Claude Opus 5 both move from 286 to 406. The growth is in the system prompt that the API includes automatically to enable tool use, for requests with at least one tool. The setting responsible is `tool_choice`: the lower figures apply to `auto` or `none`, the higher ones to `any` or `tool`.